Planning, checking, answering and screening make up one round of work on a hard mathematics problem. A single `math-proof-judge` sub-agent does the planning from a prompt called the plan brief, the ledger.py script does the checking, and workers answer the round's questions in a wave. The last step, screening, involves no launch. Labelled (a) Plan, (b) Check, (c) Wave and (d) Screen, these steps repeat from round 1 to at most round MAX_ROUNDS in the `/math-proof:siege` skill, which ships in Claude Code's math-proof plugin.